An administrator at a translation agency has created his Microsoft Foundry resource in the Azure portal and recorded its name. Now he is filling in the configuration for Claude Desktop on 3P (third-party) and cannot tell what to enter where the app expects a list of models.

One Azure step is still outstanding. Creating the resource and deploying models are separate tasks: he opens the Microsoft Foundry portal for his resource and deploys the Claude models he intends to serve to the translators. Each deployment has a **deployment name**, and he records every one of them.

Those deployment names are the values that go in the `inferenceModels` configuration key. If he deploys two Claude models, he lists both deployment names. The hosting option, Hosted on Azure or Hosted on Anthropic, is also chosen while configuring the model deployment.